**Q: I was reading `.claude/commands/commit.md` in Anthropic's claude-agent-sdk-python repo. Since it makes commits, I assumed its tool list covers every git command, pushing included. Right?**

No, the list is narrower than that. The command's frontmatter, the settings block at the top of the file, restricts its tools with this line:

```
allowed-tools: Bash(git add:*), Bash(git status:*), Bash(git commit:*)
```

Three Bash patterns appear there: one for `git add`, one for `git status` and one for `git commit`. Nothing for `git push` or any other git subcommand is listed. The entries match the command's job in the Claude Agent SDK for Python repository, which is staging changes and creating a commit.